`RTMS_TRANSCRIPT_LANGUAGE` is the Zoom RTMS enum of transcript languages. In the RTMS data types reference of the Zoom plugin for Claude (anthropics/knowledge-work-plugins), -1 means none/auto-detect, and values 0 to 36 cover 37 languages in alphabetical order, with English (9) as the default. A selection:

```
-1  LANGUAGE_ID_NONE
0   LANGUAGE_ID_ARABIC
2   LANGUAGE_ID_CANTONESE
4   LANGUAGE_ID_CHINESE_SIMPLIFIED
5   LANGUAGE_ID_CHINESE_TRADITIONAL
9   LANGUAGE_ID_ENGLISH
12  LANGUAGE_ID_FRENCH_CANADA
13  LANGUAGE_ID_FRENCH_FRANCE
14  LANGUAGE_ID_GERMAN
16  LANGUAGE_ID_HINDI
20  LANGUAGE_ID_JAPANESE
21  LANGUAGE_ID_KOREAN
25  LANGUAGE_ID_PORTUGUESE
28  LANGUAGE_ID_SPANISH
36  LANGUAGE_ID_VIETNAMESE
```